A deploy role at a smart-thermostat company has `AnthropicFullAccess` on Claude Platform on AWS. To stop it from reading anything, an engineer adds a `Deny` on `aws-external-anthropic:Get*` and `aws-external-anthropic:List*`, and assumes flagged messages are now out of reach.

They are not. The Safety Cases API, used to review messages that automated safety monitoring flagged, is authorized by actions that `Get*` and `List*` do not match, whether the statement is an `Allow` or a `Deny`. `AnthropicFullAccess` is the only managed policy that includes them, so this role still holds them. The engineer denies them by name, with `Resource: "*"` because they are account-scoped:

```text
aws-external-anthropic:RevealAccountComplianceReviewCases
aws-external-anthropic:RevealAccountComplianceReviewNotices
aws-external-anthropic:RevealAccountComplianceReviewItem
aws-external-anthropic:RespondToAccountComplianceReviewCase
```